**Q: The URL for a vault credential has both `{vault_id}` and `{credential_id}`, so I assumed the Go call is `Get(ctx, vaultID, credentialID, params)`. Why doesn't that match the signature?**

The Anthropic Go SDK gives each method on the beta service `client.Beta.Vaults.Credentials` exactly one positional string. For `Get`, `Update`, `Delete`, `Archive` and `MCPOAuthValidate`, that string is the `credentialID`, followed by a params struct, even though their paths also contain `{vault_id}`. Only `New` and `List` take `vaultID` as the positional argument.

```go
// The positional string is the credential ID.
client.Beta.Vaults.Credentials.Get(ctx context.Context, credentialID string, params anthropic.BetaVaultCredentialGetParams)

// The positional string is the vault ID.
client.Beta.Vaults.Credentials.List(ctx context.Context, vaultID string, params anthropic.BetaVaultCredentialListParams)
```

Both IDs are plain `string` values, so check which one you pass.